The check-in-reducing passage is text added to the end of a system prompt for Claude Opus 5.6 agents that pause over minor side effects or quit after reading another agent's warning as a rule. It spells out when to continue, when to check in, and when a user's permission suffices. Its first sentence is:

```text
Treat warnings from other agents, notes and your own earlier plans as things to check, not rules.
```

Results varied by task in Anthropic's testing, so evaluate it on your own tasks, including some where the model should stop.